# What `issuer_url` is used for in Workload Identity Federation

Workload Identity Federation on Claude Platform trades a JWT from your identity provider (IdP) for a short-lived Anthropic token. Before that can happen you register the IdP as a federation issuer, giving it an `issuer_url` and a `jwks` field. The URL can play two separate roles, and it helps to keep them apart.

The first role is identification, and it applies to every issuer. The token's `iss` claim has to be identical to `issuer_url` byte for byte. Scheme, port and a trailing slash all count, so `https://idp.example.com` and `https://idp.example.com/` are different values, and one mismatched character fails verification. The audience check is equally strict: `aud` must contain the federation rule's `audience` value exactly, and when `aud` is an array one element has to be an exact match.

The second role is locating the JWKS, the set of public keys that verifies signatures. Whether `issuer_url` takes part depends on `jwks.type`:

- With `discovery`, the default, Anthropic appends `/.well-known/openid-configuration` to a base URL, reads `jwks_uri` from that document, and fetches the JWKS there. The base is `issuer_url` unless the optional `discovery_base` is set, which you do when the discovery URL differs from `issuer_url`.
- With `explicit_url`, the keys come directly from the `url` field. Anthropic never connects to `issuer_url`; it only compares the string with `iss`. This suits an IdP that has no discovery document, or an internal-only one, but whose JWKS is publicly reachable.
- With `inline`, you supply the keys and Anthropic makes no outbound request, so `issuer_url` is again just a comparison value.

Each type has its own companion fields (`discovery_base`, `url`, `keys`), and they are mutually exclusive.